The `<server>` part of a Claude Code MCP permission rule such as `mcp__<server>__*` must be spelled the way the server's name appears in its tool names, which can differ from the name you configured. Characters such as `.` or spaces turn into `_` there. A server configured as `my.server` is therefore matched by `mcp__my_server__*`, as in this settings example:

```json
{
  "permissions": {
    "allow": ["mcp__my_server__*"]
  }
}
```